A platform engineer rolls out a rule that confines Claude's shell commands across the company's Macs. The next day, iOS developers report that Claude no longer operates their simulated devices, although nobody touched a simulator setting.

On Claude Desktop v5.1231.0 or later, requiring the sandbox in managed settings can switch off Claude's iOS Simulator tools in Claude Code Desktop (public beta, macOS). The trigger is this pair set together:

```json
{
  "sandbox": {
    "enabled": true,
    "allowUnsandboxedCommands": false
  }
}
```

Setting both keys in either of two places is enough. One is claude.ai, in server-managed settings that the desktop app has fetched. The other is the Mac, in the `com.anthropic.claudecode` MDM (mobile device management) profile, or in the managed settings file when no such profile sets a policy key. The developers can still tap in the simulator pane themselves.